**Plugins page replaces Customize on Claude Enterprise**

The Plugins page on Claude Enterprise plans takes the place of Customize in the sidebar. It is a single page on which members find both skills and connectors, presented as plugins. Anthropic described this change in its Claude changelog entry of December 7, 2026.